**What screen widths should an MCP App handle on phones?**

*Designer here, new to Claude. I mocked up our MCP App as a fixed-width card with nice wide margins on both sides. Will that hold up on mobile?*

It needs rework. An MCP App, an interactive interface inside a Claude conversation, should be designed on mobile for variable widths, from a 320pt minimum up to tablet. Avoid a fixed-width layout and let the content reflow gracefully as the width changes.

Drop the side margins as well. Use a full-width layout, since side margins waste screen space on mobile. What you should respect is the safe area on notched devices: Claude passes pixel values in `hostContext.safeAreaInsets` for `top`, `right`, `bottom`, and `left`, which you can apply as padding on the root container.